When a multi-step task in Claude Code or Claude Cowork pauses partway through on Claude Enterprise, the user may have reached their spend limit. In that case the request already underway was allowed to finish, earlier output is kept, and only new requests are held back. There are two ways to continue: an admin raises the limit, which lets work resume right away, or the monthly reset arrives on the 1st at 00:00 UTC.